An agent uploads lesson handouts to a tutoring marketplace and may take files from one folder only. The developer wants to turn down other files with an explanation that `claude-opus-5-5` can read, without ending the session.

`ToolError` does this in the SDK browser toolset, which is in beta for Python and TypeScript. Its message is delivered to Claude as an error result, and the run continues. Python raises it, and TypeScript throws it.

The checks configured on the toolset can use it too: the URL policy, the file policy and the `confirm` approval callable. Their `ToolError` text reaches Claude exactly as written, which is why local paths should be left out:

```python
raise ToolError("That file is outside the handouts folder.")
```

A message that included `/home/tutor/drafts/` would hand that path to Claude.